**Reusing a good run as prompt material**

Once a recurring job, say renaming files in a file manager, has been completed correctly, the screenshots and tool calls from that run are worth including in later prompts as examples. This helps for repeatable tasks and UI interactions. For any task, defining the goal clearly and spelling out every step also raises performance. Both practices are prompting recommendations for the computer use tool on the Claude API, with models such as Claude Opus 5.5.